If the outcome of a workflow run matches none of the values your handler knows, the run is still over. In Claude Managed Agents (beta), a workflow run executes an agent-written program and reports its outcome on `workflow_run.status_ended`. Known outcomes include `completed`, `stopped` and `error`, and known errors include `timeout_error` and `program_error`. Write one fallback that records an unknown outcome as a run that ended some other way, and another that counts an unknown error kind as an error. The first covers `result.type`, the second `error.type`.